**vidiq-channel-audit**

`vidiq-channel-audit` is a component of the vidIQ plugin in the Claude plugin marketplace. It audits an authorized YouTube channel over a period of 30, 60, or 90 days. The audit compares performance, formats, and portfolio patterns, and then recommends evidence-led actions. Two limits are stated in the plugin's listing: the component makes its recommendations without generating content and without changing state.